**My metrics table has an empty "stop reason" column for streamed calls**

*Our proxy grabs metadata from the first event of each Claude stream, since that one looks like a message object. Non-streamed requests record a stop reason fine, but streamed ones never do. Is the field missing when streaming?*

It is sent, only in a different event than the one you inspect. In a streamed Claude Messages API response, the initial `message_start` event has `stop_reason` set to `null`, so it says nothing about why generation ended. The value is provided in the `message_delta` event, and no other event carries it.

Have the proxy watch for `message_delta` and fill the column from there. With the Anthropic Python SDK, the value is at `event.delta.stop_reason` on events whose `type` is `"message_delta"`.